The La Growth Machine extension for Claude has tools that act on conversations as well as tools that read them. Four manage conversation state, in two pairs: `snooze_conversation` with `unsnooze_conversation`, and `archive_conversation` with `unarchive_conversation`. Two others send messages: `send_linkedin_message` and `send_email_message`. La Growth Machine (LGM) is a multichannel sales outreach platform.